Tomás runs a food truck and tracks sales in an app that appears nowhere among the supported tools for his cash forecast. He assumes the app cannot be included.

In Anthropic's Small Business plugin, the cash-flow-snapshot skill treats its named connectors, such as QuickBooks, Xero, PayPal, Square and Stripe, as "the tested paths, not a wall." If an owner wants the forecast to use a tool that isn't connected or listed, the skill tells Claude to offer `build-connector`.

`build-connector` follows a fixed order. It checks the connector directory first, and otherwise it connects through Zapier. It never hand-builds against a raw API. For Tomás, the next step is to accept that offer so his app can be looked up in the directory and, failing that, connected through Zapier.